A technical program manager is planning for next year and has assumed that every agent session begins with a person typing a request. A colleague asks her whether that holds once a company uses agents heavily.

At Ramp it no longer does. CTO Rahul Sengottuvelu said in Anthropic's "Office Hours with Boris Cherny" interview that "more Inspect sessions are coming from automations than humans at this point." Inspect is Ramp's internal background agent. He explained that each of these automated sessions has some sort of trigger. Some are scheduled at a certain time of the day, and others come from external systems. A session then kicks off, and it sometimes notifies people in channels or by DM (direct message). Sengottuvelu gave this answer after Cherny mentioned that Claude Tag had taken over a lot of special-purpose bots.